`code_execution_20250522` is the legacy version of the code execution tool, a server tool on the Claude API, and it supports only Python. Each later version brings something specific:

- `code_execution_20250825` adds Bash and file operations.
- `code_execution_20260120` adds programmatic tool calling from within the sandbox.
- `code_execution_20260521` discloses the per-cell time limit in the tool description.

The 2026 versions are capability-keyed: new and old are both current, and you pick by the capability you need.